**I'm on Claude's Ultra plan. I can claim a username now and swap it for a better one later, right?**

No, a username can't be changed later, so pick one you like. As Anthropic explained when it announced the Explore page for shared artifacts on December 9, 2026, Ultra users can claim a username and make their profile public. Profiles on the Team and Enterprise plans can't be made public. Location matters too: in the EU and UK public profiles aren't available, but people there with an Ultra plan can still claim a username.